**Beyond tags and code, how does the audit judge what my pages say?**

The seo-ai-visibility audit checklist in Anthropic's Small Business plugin asks five content questions. Does each page answer a question a customer would actually type or ask out loud? Are price range, service area, hours and what is included stated plainly, or buried in marketing prose? Is anything contradicted elsewhere on the site? On that point, the checklist calls two different phone numbers common and costly. Is anything out of date, such as prices, staff, service areas or the copyright year? Finally, is there a page for each real service, or one page listing everything?